Priya runs IT for a logistics firm that has just opened a second warehouse. She tries to add the warehouse's network to the list of addresses allowed to reach her organization's Claude API account, and the request comes back refused with HTTP status 403.

She was calling the Replace IP Allowlist endpoint of the Claude API's beta organization API, `POST /v1/organizations/ip_allowlist`, and the response carried this code:

```
error_code: "ip_allowlist_changes_disabled"
```

That code means Anthropic sets this organization's IP allowlist. When Anthropic manages the list, only Anthropic support can change it, so the refusal does not come from the ranges Priya sent. Her next step is to contact Anthropic support and ask them to add the warehouse network.